`KeyUsage` and `SubjectKeyIdentifier` each carry a requirement on your own certificate authority (CA) certificate for an MCP tunnel in Claude Enterprise. `KeyUsage` must include `keyCertSign` among its values. `SubjectKeyIdentifier` must be present, and it matters again if you issue the server certificate: that certificate's `AuthorityKeyIdentifier` has to be present and match the CA's `SubjectKeyIdentifier`.